**Want more tool calls per response. What levers exist?**

Claude API, a mix of models. I'm looking for whatever raises the odds that independent lookups go out together.

**Answer:** The lever is targeted prompting, which increases the likelihood of parallel tool calls (multiple calls in one response) on all Claude models. You can apply it in two places.

One is the system prompt. For Claude 4 and later models, this line is recommended:

```text
For maximum efficiency, whenever you need to perform multiple independent operations, invoke all relevant tools simultaneously rather than sequentially.
```

The other is a specific user message, where you word the request so the operations are asked for together, such as "Check the weather in Paris and London simultaneously." Prompting raises the likelihood; it isn't a guarantee.